A warehouse company automates an old desktop inventory program by having Claude look at the screen and operate it. The developer begins each session with text-only setup turns, and the cached conversation is lost once the first picture of the screen arrives.

This follows from how the computer use tool interacts with prompt caching on the Claude API: whether screenshots are present affects the messages cache. The prompt cache stores a processed prefix in three levels, `tools` → `system` → `messages`. Toggling images between present and absent invalidates the messages level, which holds the conversation history. The tools and system levels come earlier, and that change doesn't invalidate them.

The developer should expect the invalidation when images first appear, and should avoid alternating between requests that contain screenshots and requests stripped of all images.